**When Claude asks my app to search for tools, what arguments arrive, and how many results should come back if it doesn't say?**

Two inputs are defined for the `tool_search` meta-tool in the Claude Cookbook recipe "Tool search with embeddings" (November 24, 2025). `query` is required and holds a natural language description of the tool that Claude needs. `top_k` is optional and sets the number of tools to return, with a default of 5. The Python loop reads both from the `input` of the `tool_use` block:

```python
tool_input = block.input
query = tool_input["query"]
top_k = tool_input.get("top_k", 5)
tool_references = handle_tool_search(query, top_k)
```

`handle_tool_search` is the recipe's own function. It runs the semantic search and returns one block of the form `{"type": "tool_reference", "tool_name": ...}` per match. The recipe uses the beta header `anthropic-beta: advanced-tool-use-2025-11-20`.